The sign-up flow of a chess-lesson platform has three steps for each new student: make a record, edit it, and request an enrollment link. The first two succeed, and the third is denied even though the role can both create and edit records.

The records are user profiles on Claude Platform on AWS, and the link route has a dedicated AWS IAM action. `CreateUserProfile` authorizes `POST /v1/user_profiles`, and `UpdateUserProfile` authorizes `POST /v1/user_profiles/{id}`. Neither one covers `POST /v1/user_profiles/{id}/enrollment_url`, which maps to `CreateUserProfileEnrollmentUrl`.

Adding `aws-external-anthropic:CreateUserProfileEnrollmentUrl` to the sign-up role completes the flow. CloudTrail records the enrollment URL call as a Data event, the type used for high-volume, data-plane operations, so a developer tracing these requests should look for that type and not for Management events.